**Reading an inherited spreadsheet with Claude**

A financial model that passes from one analyst to another usually holds more logic than it shows. One formula depends on a second, which depends on a third. Assumptions sit on tabs far from the cells they drive, and a single change can ripple through calculations that nobody wrote down. Adding new periods to such a file is risky until its workings are understood. Claude Academy treats this problem in a Finance use case for Claude titled "Understand and extend an inherited spreadsheet", listed at 15 minutes. The goal is to have Claude explain the formulas and structure that already exist and then add data without disturbing the original logic.

The work proceeds in two stages. In the first, Claude reads the formulas in the uploaded file along with whatever documentation is present, such as a Legend tab or comments attached to cells, and reports what it finds. Claude can also mark up the file itself, placing cell comments that explain difficult formulas, record assumptions and flag logic that was unclear. The user ends this stage with two things: an explanation in the chat and an annotated spreadsheet to consult later.

In the second stage, Claude extends the model. It follows the patterns and conventions of the original author so that old and new parts read as one coherent file, and it attaches comments to the new formulas it writes.

Cell comments are the preferred home for these explanations. A separate document tends to become detached from the spreadsheet and lost, whereas a comment moves with the file and sits beside the formula it describes.